A systems administrator at a logistics firm is puzzled when the finance team's auditors ask about her servers. She handles infrastructure, not ledgers, and wants to know why her work is part of a financial review.

The audit-support skill in Anthropic's finance plugin explains the connection through IT general controls, or ITGCs. It defines them as controls over the IT environment that support the reliable functioning of application controls and automated processes. Because those financial controls run on her environment, her practices fall within SOX 404 testing.

The skill sorts ITGCs into three groups. Access controls include provisioning, de-provisioning and privileged access. Change management includes approving and testing changes before they are implemented. IT operations includes batch job monitoring, backups and disaster recovery. She can organize her evidence under those three headings. The skill also lists a deficiency in an ITGC affecting multiple processes as an indicator of a material weakness.